**Keeping trace files small and readable during eval hill-climbing**

When a Claude-powered app handles screenshots or other binary data, pasting the base64 into an eval transcript makes the trace file much larger and fills the rendered view with meaningless characters. The `/claude-api hillclimb` workflow, which improves an app round by round against a fixed eval, avoids this by never embedding raw base64 or binary blobs in trace text. Every image or binary payload gets written out as its own file alongside the trace, called a sidecar file.